`org_domain_sso_enforcement_updated` is a Claude Compliance API activity type recording that a verified domain's single sign-on (SSO) requirement changed, per surface. `org_domain_sso_routing_updated` records that a verified domain's SSO routing was saved or changed. The routing record lists the identity provider connections that the domain's users sign in through, both before and after. If a save changed nothing, those two lists are the same.